**How does `ant apply` remember which agent belongs to which file?**

*My Managed Agents files contain names but no IDs of their own. How does the Anthropic CLI know what to update the second time, and must I retype every path?*

The mapping lives in `claude-lock.json`. When `ant apply` (`ant` 2.18.0 or later) syncs your files to the Claude API, it records each resource's ID there. Commit that file: the next run uses it to update the same resources instead of creating duplicates. The first run writes it in the directory where you run the command, so use the repo root.

You don't need to repeat the paths afterwards. With no file arguments, the command reconciles every file that the lock file already tracks:

```sh
ant apply
```